**Lowercase with hyphens: naming a skill for Claude**

`brand-guidelines` and `pdf-editor` share a pattern: both are brief, both describe plainly what they cover, and both are written in lowercase with a hyphen between the words. Anthropic offers them in its guide "How to create Skills" as models of the convention it recommends for one part of a SKILL.md file, the file holding a skill's custom instructions for Claude. That part is the skill's name.